`error.details.error_code` is the response-body field in which the Claude API's beta List Slack Workspaces method reports its method-specific error codes. The method, `GET /v1/organizations/claude_tag/slack_workspaces`, lists the set-up Claude Tag Slack workspaces that an organization owns. When a call fails with one of the method's own errors, the code appears as the value of this nested field, for example `api_key_scope_missing`. The path runs from `error` to `details` to `error_code`.